**Locating the error code after a failed Bundle repositories request**

When a request for a Claude Tag Bundle's GitHub repositories fails, a client can face two kinds of error from the Claude API's beta Get Bundle Repositories endpoint. One kind is the general HTTP errors that every method may return. The other is a code specific to this endpoint, for example `claude_tag_writes_not_enabled` with HTTP status 403. To read such a code, the client parses the response body and takes the value at `error.details.error_code`.